"It's still returning answers, so they must still be cleared," says an engineer at a SQL-assistant company. A retail client's requests have been flowing through the company's workspace with zero data retention (ZDR) for months, and every call to the Claude API succeeds.

Success says nothing about approval. A request sent through the wrong workspace, ZDR versus 30-day retention, returns no error, and Anthropic can withdraw an approval it gave earlier. The platform has to check each status on a schedule. In Python, the scheduled job retrieves each end customer's user profile by ID:

```python
client = anthropic.Anthropic()

profile = client.user_profiles.retrieve(profile_id)

print(profile.programs)
```

It then reads `programs.efs.features.data_retention_exemption.status`. If the value is no longer `active`, the client's requests move back to the workspace with 30-day retention. The list call can't serve this job, as it doesn't return the status.